**Change board minutes: Amazon S3 storage for Enterprise Frontier Safeguards**

*Subject: customer-owned storage for Enterprise Frontier Safeguards (EFS, in beta), with a new bucket and an existing one.*

**Item 1: setup file for the new bucket.** The CloudFormation template from the **Create in AWS** step was circulated. (The step can supply a Terraform file instead.) It contains the complete policy of each role, including all actions and conditions. Agreed: nobody runs it until it has been reviewed.

**Item 2: Anthropic's access.** Anthropic's IAM roles, named with the prefixes `anthropic-storage-broker-` and `anthropic-review-broker-`, may call `sts:AssumeRole` and `sts:SetSourceIdentity` on this setup's roles in the bucket's account, and the setup files permit them nothing beyond that. The Amazon S3 and AWS KMS work that follows is carried out as the setup's roles, which are principals in our account.

**Item 3: AWS organization policy exception.** Two options were discussed. A narrow exception for those two calls should be enough, but the account-wide exception is the only one with which Anthropic has seen **Test setup** pass. It was noted that **Test setup** never tries the `review` role. If the narrow option is chosen, a passing test won't confirm that `anthropic-review-broker-` is covered. Action: the policy administrator confirms that both prefixes appear in any narrow exception.

**Item 4: lower `ReviewExpiryDays` on the existing bucket.** This value sets the days until Safety Case files and our responses expire. The proposer expected only new files to be affected. Correction recorded: files already stored take the new number too, so older files can expire and earlier versions can be removed. Deferred until the ages of the stored files are known.